# Worked Example: Planning File Handling for a Multitenant Catalog Assistant

A team is building a product catalog assistant for 300 retailers. Retailers upload product photos and PDF manuals, which the team stores with the Claude Files API and references by `file_id`, the identifier returned for each upload. The plan takes shape in five decisions.

**Workspaces.** Each retailer gets a separate workspace, because the workspace is what isolates files. Three hundred fits within the default limit of 1,000 per organization, and the account team is the contact if growth demands more.

**Platform access.** On Claude Platform on AWS, an IAM policy can grant or deny access to a workspace by naming it. The team notes that Claude Models on Google Cloud (Anthropic managed) works differently: an IAM role there applies to all workspaces in the project, so workspaces sharing a project do not restrict who reads, uses or manages their resources.

**File IDs.** The backend holds a table linking users to their files. It rejects any `file_id` supplied by an end user, since such an ID could expose another user's upload.

**Models and products.** Messages requests can reference a file on any model that supports its type. Photos work on every current Claude model, while the team looks up model support for PDFs in the PDF feature's documentation. A later Managed Agents version would either mount files in the session's sandbox or cite a `file_id` in a `user.message` event.

**Cleanup.** The Files API is not eligible for zero data retention (ZDR). Files persist until explicit deletion or their configured expiration, so the backend deletes a manual when its product is retired.